A content lead reviews announcement drafts that several teammates request from @Claude in the same Slack channel. She keeps making identical edits to headline capitalization and product terms, and she has started pasting a reminder into each thread.

Claude Tag removes that repetition through channel memory, the set of entries saved for a channel. Claude follows the tone and terminology rules stored there, so a brand voice rule saved one time governs every later draft in that channel. Because the rule belongs to the channel, it covers her teammates' threads as well as hers.

She saves a rule by starting a message with `@Claude remember for this channel:` and stating the rule after the colon. No connection to another tool is needed, since brand voice rules work on Slack content alone. She keeps each entry short, because long entries crowd out everything else.